**Q: We're heading into review season and someone suggested using Claude with our Shapes data. Does the plugin have anything for performance reviews, or is it mostly employee lookups?**

It goes beyond employee lookups. Shapes MCP, the link between Claude and your live HR data that the Claude Marketplace lists as the Shapes plugin, includes five performance review tools. Three have names that start with `get_`: `get_performance_review_cycles`, `get_performance_review_participants` and `get_performance_review_reviewers`. The remaining two have names ending in `_insights`: `performance_review_cycle_insights` and `performance_review_participation_insights`. Going by their names, the set covers review cycles, the people taking part in reviews and the reviewers.